**Q: My plan for Claude Enterprise costs is to set tight caps, then bump them whenever spend goes up. Anything wrong with that?**

Both halves are worth rethinking. First, size spend caps to typical usage. Caps sized that way keep members working instead of paused, so adoption isn't throttled during your rollout.

Second, don't treat the cap as your only lever. When spend climbs, the monthly review of spend caps and requests should move the settings, not just the caps. In Claude Academy's example, the company Pluto's spend settings include a mid-range default model and per-member overrides for a few Platform engineers, alongside its organization ceiling and group caps. A review that only changes cap amounts leaves the other settings unexamined.